**Telling Claude which display modes an MCP App supports**

A developer whose MCP App UI works both in the conversation (`inline`) and in the side panel or full screen (`fullscreen`) can declare that to Claude from the script of the view, meaning the rendered instance of the UI. The declaration goes into the MCP Apps SDK `App` constructor. The first argument holds the name and version, and the second argument carries the list of modes under the key `availableDisplayModes`. In TypeScript:

```ts
const app = new App(
  { name: "example-app", version: "1.0.0" },
  { availableDisplayModes: ["inline", "fullscreen"] }
);
```